`morning-plant-pulse` is Chain 3 of the Claude for Manufacturing plugin, a chain being a sequence of skills run in order. Its members are `data-consolidate` first, `daily-production-report` second, and finally the publish step of `morning-plant-pulse` itself. The skill writes the sequence this way:

`data-consolidate` → `daily-production-report` → publish

The publish step creates or updates the site's Operations Command Center dashboard.